A head of nursing education has eight staff appraisals due next month. Her written comments tend to come out vague, and she also has to prepare for the meeting where managers compare their ratings. Anthropic's HR Plugin, built primarily for Cowork and also working in Claude Code, offers a slash command that structures the whole performance review:

```
/performance-review
```

Running `/performance-review` gives her three pieces: self-assessment prompts for her staff to answer, a manager review template for her own write-ups, and calibration prep for the comparison meeting. The command also addresses the vagueness, since it helps structure feedback that is "specific, actionable, and fair," in the words of the plugin's README. She can supply everything through manual input. If an HRIS were connected through MCP, it would add review history.